**Q: What does a tool look like once it's been turned into text for Claude's embedding-based tool search? A concrete sample would help.**

Take `get_weather`, the first tool in the Python `TOOL_LIBRARY` list of the Claude Cookbook recipe "Tool search with embeddings". The recipe's `tool_to_text` helper converts a tool definition into text for embedding, and its test call is:

```python
sample_text = tool_to_text(TOOL_LIBRARY[0])
print(sample_text)
```

That produces three lines:

```
Tool: get_weather
Description: Get the current weather in a given location
Parameters: location (string): The city and state, e.g. San Francisco, CA, unit (string): The unit of temperature
```

The first line carries the name and the second carries the description. The third lists each parameter with its type in parentheses, followed by its description. The `unit` parameter's enum values, `celsius` and `fahrenheit`, do not appear in this text.